**After my app asks the host to toggle Zoom AI Companion, I should check for a timeout as well as the agree flag before treating it as approved. Have I got that right?**

Yes. In the Zoom Meeting SDK for Windows, the response to your app's own request arrives in `onAICompanionFeatureSwitchRequestResponse(bool bTimeout, bool bAgree, bool bTurnOn)`, a callback of `IMeetingAICompanionCtrlEvent`. The example in the partner-built Zoom plugin of Anthropic's knowledge-work-plugins repository treats the request as approved when `!bTimeout && bAgree`, meaning that it did not time out and was agreed to. The third parameter, `bTurnOn`, plays no part in that approval test.

```cpp
void onAICompanionFeatureSwitchRequestResponse(
    bool bTimeout, bool bAgree, bool bTurnOn) override
{
    if (!bTimeout && bAgree) {
        // Request approved
    }
}
```